`gcloud container clusters describe` finds the address to block when self-hosted Claude Managed Agents sandboxes run on Google Kubernetes Engine (GKE):

```bash
gcloud container clusters describe my-cluster --format 'value(endpoint)'
```

With your cluster's name in place of `my-cluster`, it prints the cluster's API endpoint. That endpoint usually has a public address, and the documented install lets sandboxes reach the public internet, so you list the address under `egress.clusterCIDRs` in the sandboxes chart's values.